At month end, a bookkeeper for a landscaping firm faces a folder of invoices that must become one spreadsheet. She knows exactly what the finished sheet looks like. What she dreads is feeding the material to Claude piece by piece and assembling the rows herself.

Claude Cowork is the better choice than Claude Chat when there is a clear deliverable and the work touches the user's files or tools. Building a spreadsheet from a folder of inputs is a typical case, along with producing a document, pulling together research from several places, or taking an action in the browser. She selects Cowork in the mode picker on the home page, gives it the invoice folder, describes the columns she wants, and hands off the whole job. Her part is to review the spreadsheet that comes back.